**Design note: accounting for refusals in Resumable Messages turns**

Our cost report covers turns that use Resumable Messages, the Claude API beta in which a paused turn continues through resuming requests. This note describes how the report treats refusals, because a refused request can still carry charges.

*Refusal during a resume.* When a turn resumes, the API replays the incomplete block, meaning the content block that was unfinished at the pause. If the refusal comes after that replay has begun, we pay for the request's input and for any new output. The applicable rates are those for a refusal partway through the response. The refusal category does not change this, so the report needs no branch by category for this case.

*What the input includes.* The input of a resuming request is larger than the original prompt. Earlier output that the model sees is charged as input, with the incomplete block counted in `input_tokens`. A refusal after replay begins therefore carries that input cost even when little new text was produced.

*Another model restarting the text.* Ordinarily, output is counted in `output_tokens` only once across a resumed turn. If a second model starts refused text again, we are charged for what the first model wrote and for what the second model writes. The report keeps both amounts instead of counting only the text that reaches the user.

*Decision.* The report sums usage over all requests that the API served for the turn, including refused ones and retries.